Volunteers maintaining an astronomy club's telescope booking software describe their changes in ordinary sentences. The lead developer wants Claude to turn those into uniform history entries, and a paragraph of formatting rules has not produced them.

Anthropic's example commit-message Skill shows an approach to copy. An Agent Skill holds instructions in `SKILL.md` for Claude to read, and this one pairs plain change descriptions with finished messages:

````markdown
**Example 2:**
Input: Fixed bug where dates displayed incorrectly in reports
Output:
```
fix(reports): correct date formatting in timezone conversion

Use UTC timestamps consistently across report generation
```
````

It gives three such pairs. The other two begin `feat(auth): implement JWT-based authentication` and `chore: update dependencies and refactor error handling`. Only after the pairs does it state the rule: "Follow this style: type(scope): brief description, then detailed explanation." The examples carry the style and level of detail more clearly than a description alone.